**Q: A second predictor is confident my binder binds, but it docks somewhere other than I designed. Under binder-gauntlet that still passes, doesn't it?**

No. Check A1 of binder-gauntlet, a skill in Anthropic's anthropics/life-sciences repository, treats a confident prediction in a different pose as a failure. A1 has Claude re-predict each binder–target complex from sequence, several seeds each, with at least one predictor not used in design or scoring, two if available (e.g. AF2-multimer, Boltz, Chai, Protenix/AF3-class). It records interface confidence (ipTM, interface pAE, ipSAE) and agreement with the designed pose (DockQ, interface RMSD, binder RMSD after target superposition).

With only one independent predictor, Claude runs more seeds and labels section 1 of the validation dossier "single-predictor". With none, it says so and reports A2, A3, A5 and A9 using the design-time predictor, marked not independent.